The `disabled` thinking type is one of three things to change in Messages API code that migrates to Claude Opus 5.6 from Claude Opus 5, 4.8, 4.7, 4.6, 4.5, 4.1, or Claude Sonnet 5. Remove it from your requests. Next, replace forced tool use with `auto`. Finally, if the application uses computer use, move it to the computer use toolset and update the agent loop to match.